**How to keep serving an end customer who leaves EFS on Amazon Bedrock**

An end customer may leave Enterprise Frontier Safeguards (EFS) or lose approval while still using a platform's product. EFS keeps retained prompts and responses in storage that the customer controls. These steps are for platforms that serve Claude to end customers through Amazon Bedrock.

In Claude Platform terms, the change resembles going from a workspace with EFS on to one without it. Bedrock expresses the first as the end customer's project and the second as requests that name no project.

**1. Check the model.** Claude Fable models and Claude Opus 5.6 can be served to end customers without EFS only after the retention mode is `aws_review`. The mode is set on your AWS account with `put-account-data-retention`, separately in each Region that you use, not once for all Regions:

```bash
aws bedrock put-account-data-retention --mode aws_review --region us-east-1
```

**2. Drop the project ID from requests.** Keep sending `user_profile_id`, the ID of the profile that identifies the end customer to Anthropic, and remove the project from wherever your API carries it:

| API | Remove |
| --- | --- |
| Messages | `anthropic-workspace-id` header |
| `InvokeModel` | `X-Amzn-Bedrock-ProjectIdentifier` header |
| `Converse` | `projectIdentifier` in the body |

**3. Turn EFS off for the project.**

```bash
aws bedrock put-trusted-access-program-project-enrollment \
  --program-identifier anthropic-efs \
  --project-identifier "$PROJECT_ID" \
  --opt-in disabled \
  --region us-east-1
```

Do step 2 before step 3. Once EFS is disabled, requests that still name the project can fail with a 400 error.

From this point the customer's requests carry the user profile ID alone, and Amazon stores and reviews whichever of them are retained.